**Customizing or hiding the text Claude Code adds to commits**

*Hi, I'm fairly new to this. Commits made through Claude Code end with a co-author line. Can I put our own wording there, or remove it?*

Both are possible with `attribution.commit`, a string that can go in any Claude Code settings file (user, project, local or managed). It sets the attribution text added to git commits, including trailers, the lines such as `Co-Authored-By` at the end of a commit message. This example swaps the default for a custom line and a custom trailer:

```json
{
  "attribution": {
    "commit": "Generated with AI\n\nCo-Authored-By: AI <ai@example.com>"
  }
}
```

To hide commit attribution, set `commit` to an empty string, `""`. Pull request text and the session link are controlled separately by `attribution.pr` and `attribution.sessionUrl`.